A persistent, project-aware setup is the goal when a developer combines CLAUDE.md, smart prompting and structured workflows in Claude Code, Anthropic's tool for handing off coding work from the terminal. How those three elements help create such a setup from day one is among the listed topics of an on-demand session for newcomers, the Anthropic webinar "Claude Code in an Hour: A Developer's Intro".